`null` is how the Security posture results endpoint of Claude Platform's Compliance API marks a field that has no value. Every field is always present in the response, and none is dropped for being empty. In this excerpt, a manual control still carries both keys although they hold nothing:

```json
{
  "id": "oauth_conditional_access",
  "setting_name": null,
  "current_value": null
}
```